Next month's task list at a wedding venue network includes one vague ticket: "refresh the cert for Claude's booking calendar access." The developer who picks it up wants to break it into subtasks.

The access runs over a Claude Enterprise MCP tunnel with the company's own server certificate, and renewal splits into four steps:

1. From your certificate authority (CA), issue a new `tls.crt` and `tls.key` that meet the server certificate requirements.
2. Check the new certificate, and go on only if it passes.
3. Write both files to each install, whether it runs on Helm or Docker Compose.
4. Read the `mcp-proxy` log on each install and look for `TLS certificate reloaded`.

The second subtask blocks the third, because the proxy can't detect a certificate that the tunnel doesn't trust. No restart subtask is normally needed, since the proxy loads the new certificate while it runs.